**My iOS app is in a Claude Code project, and projects run in the cloud. How is Claude supposed to test it in a simulator?**

It uses Remote Control. In Projects, Claude works in the cloud by default, while Apple's iOS Simulator runs on your Mac. Remote Control lets Claude work on your Mac instead, so it can test the app there. You watch the test in the iOS Simulator pane of Claude Code Desktop, a live view of the simulated device that is in public beta on macOS. Set up Remote Control on the Mac first, then ask Claude to use it. This route needs Claude Desktop v19.28495.0 or later, and on Team and Enterprise plans Remote Control must be on for your organization.